Pearson Professional Assessments delivers the exams for Anthropic's role-based Claude certifications, the four credentials that Claude Partner Network members can earn. Those exams are both proctored and identity-verified. This applies to the Claude certifications announced together with the three new additions: Claude Certified Associate: Foundations, Claude Certified Developer: Foundations, Claude Certified Architect: Professional, and the earlier Claude Certified Architect: Foundations.